Someone who wants to capture meeting notes, go through them later, and pass them to others while working in Claude can use a plugin from the Claude marketplace for that job. The plugin is named Meeting.ai, and its marketplace entry describes it as a way to record, read, and share meeting notes with Claude.